After a redesign, a furniture maker suspects that search engines and AI assistants can no longer read his shop's website. His developer asks what exactly she should verify.

Four technical checks in the audit checklist of the seo-ai-visibility skill, in Anthropic's Small Business plugin, concern whether crawlers, the programs that fetch pages automatically, can get at the content.

Robots rules pass when no blanket disallow is blocking search or AI crawlers by accident. The sitemap, the file listing the site's pages, passes when it is present, current, lists real URLs and is referenced in robots.txt. Rendering passes when the main content appears in the raw HTML response, without JavaScript having to run. Canonical tags, which state a page's preferred address, pass when there is one per page and it points at the page itself, unless pages are being deliberately consolidated.